A finance export that moves off Claude's legacy cost report will find one of its old groupings missing from the beta Usage and Cost Analytics API. Finer detail is still available on `/v1/organizations/analytics/cost`, which can divide cost by `cost_type` and by `token_type`. Using either one, or both, costs none of the five `group_by[]` dimensions allowed per request. The grouping that is gone is `description`, which belonged to `GET /v1/organizations/cost_report`.